### Who fetches the Google access token for Claude Tag?

*We want Claude to call a Google API from our Claude Tag setup. Do we need our own job that mints access tokens and pushes them in?*

You don't. Add a `gcp_service_account_key` credential to the Claude Tag Bundle. Claude Tag then gets the access token from Google itself and adds it to Claude's request. Two fields in `auth` are required: `key`, a secret holding the text of the Google Cloud service account's JSON key file as a string, and `scope`, one or more OAuth scopes separated by spaces.

```python
auth={
    "type": "gcp_service_account_key",
    "key": Path("service-account-key.json").read_text(),
    "scope": "https://www.googleapis.com/auth/devstorage.read_only",
}
```

That snippet is Python, with `Path` imported from `pathlib`. The Claude Tag API is in beta and available only to Claude Enterprise organizations.